**I run a small shop and I'm itching to automate something with AI. My instinct is to just start writing prompts. Is that the right first move?**

Hold off on the prompts for a moment. Claude Academy's AI Fluency for Small Businesses course puts a different step first, called Problem Awareness. It means analyzing the workload your business actually has. Two questions drive that analysis: what are customers asking, and which patterns repeat? For a shop, that could mean reading through recent customer inquiries and noticing that the same questions about opening hours or the return policy keep arriving. With that picture in hand, you can move on to deciding which tasks AI should take and describing the system you want.